Reporting on Claude Code use from a program does not fall to the Admin API, which manages members and other parts of an organization, or to the Compliance API, which reads activity records. It falls to the Analytics APIs. That same name covers exactly one other kind of report: how people in a Claude Enterprise organization use Claude. The plural name thus spans Claude Code reporting and Claude Enterprise reporting.